**Same start and end time gives a 400 on the local session list**

Calling `GET /v1/compliance/apps/sessions/local` in the Claude Compliance API with identical values for `created_at.gte` and `created_at.lt` fails. I expected an empty list.

**Answer:** This endpoint, which lists sessions that run on users' machines, checks the order of your bounds. If you send a lower bound (`created_at.gte` or `created_at.gt`) and an upper bound (`created_at.lt` or `created_at.lte`), the upper must come after the lower. Otherwise you get a 400 `invalid_request_error` naming both parameters:

```text
created_at.lt must be strictly after created_at.gte.
```

Equal values pass for just one pairing, `created_at.gte` with `created_at.lte`. For that pair, a reversed range returns `created_at.lte must be at or after created_at.gte.` Move the upper bound later, or drop one of the two bounds.